**After Claude compacts my conversation, do I have to delete the old messages myself? I was about to write pruning code.**

You don't need it. With threshold compaction (beta) in the Claude Messages API, the summary arrives in a `compaction` block, and your job is to append the response, that block included, to your messages. In Python, where `response` is the result of your `client.beta.messages.create` call and `messages` is your conversation list:

```python
messages.append({"role": "assistant", "content": response.content})
```

On the next request, the API automatically drops every content block that comes before the `compaction` block and continues the conversation from the summary. Append the whole of `response.content` so that the block is carried along.